To make Claude better at a specialized job, for example following an organization's brand guidelines or handling Excel, a user can gather instructions, scripts, and resources into a folder that Claude loads when needed. Anthropic calls these folders Agent Skills, or Skills for short. The mechanism was already behind the spreadsheets and presentations that Claude apps created, and its introduction let people build their own for Claude apps, Claude Code, and the API.